**Migration notes: from a blocking tool loop to an async one (Python)**

A blocking loop on the Claude Messages API returns a turn's tool results only after the slowest call is done. With async tools, which need no beta header of their own, a slow call is answered with a `tool_result` of `status: "running"` and its late result follows. The wait tool also has to be declared in `tools`. The example Python loop, based on the docs tutorial "Build an async tool loop", shows what else changes.

| Part of the loop | What the async example does |
| --- | --- |
| Slow tool (`run_tests`) | Starts the tests, then answers at once with a running result |
| Quick tool | Answers at once with a final result, even while tests run |
| Building the reply message | Includes any late results that are ready |
| Client retries | Up to 10 per failed request, where the SDK default is 2 |

The higher retry count protects work in progress: a brief API overload would otherwise end the loop with a call still running.

Exit conditions need rewriting. An ended turn stops the loop only if no call is running, or if no running call finishes within a 30-minute wait. Any other stop reason, `max_tokens` for example, also stops it, and that response stays out of `messages`.

Cleanup moves into a `finally` block, so it also covers failed requests and errors during a wait. The block appends unsent final results to `messages`, halts the work of each running call, and records a `failed` result for that call. It never has a wait call to answer, because a response enters `messages` only after each of its calls has a result.